# Which model reviews actions in Claude Code auto mode

In auto mode, Claude Code has a classifier model review Claude's actions instead of prompting you to approve them. The classifier is selected separately from the model you work with in the session.

By default, classifier requests go to Claude Sonnet 5. Some sessions have the server review actions as part of their model requests. When `/status` shows `Auto mode server` as `Enabled`, Claude Code sends classifier requests only for calls outside that server review.

Some sessions use a different classifier model. The following cases are among them, and when more than one matches, the first applies:

1. **The session has an Anthropic-configured classifier model.** That model is used, and the debug log shows which one it is.
2. **The session runs on Claude Sonnet 4.6.** The classifier is Sonnet 4.6.
3. **`ANTHROPIC_DEFAULT_SONNET_MODEL` is set.** The classifier is the model in that variable, unless that model is Claude Sonnet 5.5 or later, or Opus 5.5 or later. In those cases the classifier is Sonnet 5.

Sonnet 5, or the model in `ANTHROPIC_DEFAULT_SONNET_MODEL`, may be unavailable from your provider or excluded by a model policy. Claude Code then runs the classifier on a fallback model, which is the session's own model, or an Opus model in a Fable session.

The classifier starts from a narrow trust boundary. It trusts your working directory and the git remotes configured for it when the session started. A remote that you add with `git remote add` or repoint with `git remote set-url` during the session isn't trusted. Everything else is treated as external until you configure trusted infrastructure.